A newly hired communications director suspects that her company's writing rules are spread over half a dozen tools, and she wants to know where to look and what to type into each search box. Tribe AI's Brand Voice plugin for Claude Cowork covers this in its discover-brand skill, which is run with `/brand-voice:discover-brand`. The skill includes a reference file, `search-strategies.md`, kept at `partner-built/brand-voice/skills/discover-brand/references/` in the anthropics/knowledge-work-plugins repository. It is organized platform by platform and gives query patterns and tips for finding brand materials in Notion, Atlassian Confluence, Box, Google Drive, Microsoft 365 (SharePoint and OneDrive), Slack and others. The advice differs by platform because the contents differ: Box tends to hold official brand documents, while Slack holds informal brand discussions.